**Replying to one participant's ping in a Zoom Video SDK session**

When a participant sends a JSON ping over the command channel, the Zoom Video SDK's mechanism for custom messages within a session, the Linux example in the Zoom plugin answers that participant alone rather than the whole session. Detection is a substring check on the raw command text, and the pong is delivered with the targeted `SendToUser` call of the example's `CommandHandler` class. Both steps live in the delegate method `HandleCommand`.

```cpp
if (cmd.find("\"type\":\"ping\"") != std::string::npos) {
    m_cmdHandler->SendToUser(sender, "{\"type\":\"pong\"}");
}
```